**Tunnel maximums and what to do on reaching one**

The tunnel maximums set the limit at which a Claude Enterprise MCP tunnel refuses a tunnel client. A refused client logs `relay reports this tunnel at capacity`. The response is to stop a tunnel client that you don't need and to remain under the limit from then on. On Helm, one way is to reduce `gateway.replicaCount` and apply the change. If the Helm install has no choice but to run at the limit, change its rollout strategy.